**Review: a key list labeled as Admin Console ready**

A colleague preparing a rollout of Claude Desktop on 3P (third-party deployments) submitted this list of managed-configuration keys.

```text
# Keys that work with the Admin Console
organizationInstructions
disableDeepLinkRegistration
claudeAiImport
builtinBrowserEnabled
builtinBrowserBlockedDomains
disableNonessentialTelemetry
deploymentOrganizationUuid
deploymentMode
disableDeploymentModeChooser
requireCoworkFullVmSandbox
```

**Keys 1 to 3: correct.** In order, they are "Organization instructions", "Disable claude:// deep-link handling" and "Claude.ai data import". They are Capabilities keys, and each also works with the Admin Console.

**Keys 4 and 5: correct, possibly incomplete.** `builtinBrowserEnabled` ("Allow the built-in browser") and `builtinBrowserBlockedDomains` (blocked sites) are badged. Their companions `builtinBrowserDefaultDomainPolicy`, for the default site policy, and `builtinBrowserAllowedDomains`, for allowed sites, are badged Capabilities keys too. Add them if the plan covers site access.

**Keys 6 and 7: correct.** "Block nonessential telemetry" and "Organization UUID" belong to Telemetry & updates and work with the Admin Console. So do the neighboring `disableEssentialTelemetry` ("Block essential telemetry") and `disableNonessentialServices` ("Block nonessential services").

**Keys 8 to 10: remove from this list.** `deploymentMode` ("Deployment mode"), `disableDeploymentModeChooser` ("Disable Claude.ai sign-in") and `requireCoworkFullVmSandbox` ("Require full VM sandbox") are Capabilities keys without an Admin Console badge. A shared word is no guide here, since `deploymentOrganizationUuid` has the badge and `deploymentMode` does not.

**Requested change:** put the last three keys under a second heading for the general routes. Those are an MDM (mobile device management) profile, the local configuration file or a bootstrap server, unless a label on a key's reference entry says otherwise.